**Q: If the launch-review memo has a privileged header on it, I can post it to our company-wide list and it stays protected, right?**

Not according to the skill. The product-legal launch-review skill in Anthropic's claude-for-legal repository has a destination check, which holds that public channels, company-wide lists, counterparties or opposing counsel, vendors, and clients (for work product) waive the protection. If you name a destination, Claude is told to ask whether it is inside the privilege circle. When it looks outside, the skill has Claude flag that and offer a privileged version for legal only, a sanitized version for the broader channel, or both. It warns against silently applying a privileged header and then helping paste the text somewhere the header won't protect it.